`drun_01abc124` is the ID of an example failed deployment run, the record of one trigger attempt by a Claude Managed Agents (beta) scheduled deployment:

```json
{
  "type": "deployment_run",
  "id": "drun_01abc124",
  "deployment_id": "depl_01xyz",
  "trigger_context": { "type": "schedule", "scheduled_at": "2026-05-09T00:00:00Z" },
  "session_id": null,
  "error": {
    "type": "environment_archived_error",
    "message": "environment `env_01abc` is archived"
  },
  "agent": { "type": "agent", "id": "agent_01ghi789", "version": 3 },
  "created_at": "2026-05-09T00:00:01Z"
}
```

The `session_id` is `null` because session creation was rejected, and `error` states the cause as both a type and a message. The `agent` object records the agent's ID and version.